Teardown has to wait after your workspaces leave a customer-owned Amazon S3 bucket in the Enterprise Frontier Safeguards (EFS) beta. Anthropic's access and the bucket both stay until two conditions hold: all of its contents have passed the retention period, and **Storage destinations** in the Claude Console no longer lists it. Even then, some objects stay in the bucket. Preserve the bucket along with its IAM roles, KMS key, lifecycle rules and versioning for as long as its status reads **Draining**.